**When to open an issue before a pull request on the Zoom plugin**

Whether a discussion must come first depends on the size of the change. Proposing a new use case or skill starts with an issue that discusses the idea, and only then moves to a fork, a feature branch, work that follows the skill format guidelines, and a pull request. Correcting a typo or clarifying wording skips the issue: a fork, the edit and a clearly described pull request are enough. This split is the contribution process of the partner-built Zoom plugin in the GitHub repository anthropics/knowledge-work-plugins.